**An inventory service that accepts only one JSON shape**

Picture a backend that stores product records and rejects anything with the wrong fields, and a developer who wants Claude to write those records through the Messages API. The record's shape gets written as a JSON schema and sent with the request, inside an object whose `type` is `json_schema` and whose `schema` field carries the definition. That object is the value of `output_config.format`, and the feature is called structured outputs. Before storing anything, the backend should confirm a `stop_reason` of `end_turn` and read the final `text` block, since responses that stop for other reasons can have missing or incomplete JSON.